Prompts and completions from Claude Desktop on 3P (third-party) with Microsoft Foundry do not always stay on Azure infrastructure. Under one of the two hosting options for Claude models, they travel to Anthropic's own infrastructure, and inference happens there. That option is called Hosted on Anthropic. It is set on the model deployment in Microsoft Foundry, where Hosted on Azure is the other choice.